**Which key points Claude Desktop at a server that returns per-user settings, and can users override what it sends?**

*Each of our teams needs different settings. What do I put on the device?*

The key is `bootstrapUrl`, a string available since Claude Desktop 1.10628.0. Its value is the HTTPS endpoint of your bootstrap server, which returns a per-user JSON config overlay:

```json
{ "bootstrapUrl": "https://config.example.com/bootstrap" }
```

Values in the response override local settings and become read-only. `bootstrapUrl` is MDM only: set it in an MDM profile or the local configuration file, since Claude Desktop ignores it in a server response. One caution if you have no MDM and users import the key from a JSON file: they can change or remove imported keys, so importing alone doesn't keep a device on your server's configuration.